**I need a model that knows about things from summer 2026. Which Claude models go that far, and what does "reliable knowledge cutoff" mean?**

A reliable knowledge cutoff is the date through which a Claude model's knowledge is most extensive and reliable. Claude Opus 5.6 and Claude Sonnet 5.6 reach furthest, with a cutoff of Oct 2026, so they are the ones that span the whole summer. Claude Fable 5.2 and Claude Haiku 5.5 have a cutoff of Jun 2026, which leaves July and August outside their reliable range. The legacy Claude Opus 4.8 falls well short of what you need: its reliable knowledge cutoff is Jan 2026, and its training data cutoff is Jan 2026 too.